**Questions and answers on the Mary plugin for Claude and its tools**

*How many tools does Mary list, and how are they named?*

Mary's entry in the Claude Marketplace names 17 tools. Sorting them by their first word makes the set easier to remember:

| First word | Count | Tool names |
|---|---|---|
| get | 5 | `get_audit_trail`, `get_document_index`, `get_draft_templates`, `get_matter_summary`, `get_workspace` |
| assistant | 2 | `assistant_reply_to_elicitation`, `assistant_wait_for_run` |
| render | 2 | `render_search_results`, `render_workspace` |
| search | 2 | `search_matters`, `search_workspaces` |
| used once each | 6 | `analyze_bank_statements`, `ask_fact_explorer`, `create_chronology`, `draft_document`, `export_workspace`, `query_workspace` |

*Which words recur across the names?*

"Workspace" or its plural occurs in five of them: `export_workspace`, `get_workspace`, `query_workspace`, `render_workspace` and `search_workspaces`. "Matter" or "matters" occurs in two, `get_matter_summary` and `search_matters`, and "draft" in two more, `draft_document` and `get_draft_templates`.

*What does the plugin let someone do?*

Working directly from Claude, a user of Mary can extract, interrogate and verify the complete fact record of a matter, meaning the subject whose facts are under examination. The plugin's tagline puts it as "Organise, extract, draft, and verify the facts of your matter."

*Where do Mary's answers come from?*

By the account in Mary's marketplace listing, the user's documents supply every answer, and each answer cites where it came from. The listing adds that answers also cover what was left out and why.

*Where can the plugin be found?*

Its Claude Marketplace page is at claude.com/marketplace/plugins/mary.